The MCP Server Evaluation Guide, found at `skills/mcp-builder/reference/evaluation.md` in Anthropic's anthropics/skills GitHub repository, classes an evaluation question as poor when its answer changes over time. Such questions are meant to test whether an LLM can answer using only an MCP server's tools. The guide's example of the flaw is this pair:

```xml
<qa_pair>
   <question>How many open issues are currently assigned to the engineering team?</question>
   <answer>47</answer>
</qa_pair>
```

According to the guide, the number will move as issues are created, closed or reassigned. The question depends on a dynamic "current state" instead of stable, stationary data.